# Decision Guide: Which Interactive Connector and Which View in Claude

Interactive connectors put a live app inside Claude and carry an "Interactive" badge in the Connectors Directory.

**First, match the job to a connector.** Current ones include:

| Job | Connector |
|---|---|
| Analytics dashboards | Amplitude |
| Tasks and project boards | Asana |
| Documents and files | Box |
| Creating and editing designs | Canva |
| Contacts and outreach | Clay |
| Reviewing and annotating designs | Figma |
| Data and notebooks | Hex |
| Drafting and sending messages | Slack |

Claude uses a connected service's interactive interface, like an MCP app, when it handles the request. If none fits, Claude can generate custom visuals, meaning diagrams, charts and simple interactive elements built from scratch.

**Second, know which display suits the work.** Inline cards sit in the conversation and suit quick summaries, confirmations and single actions. The side panel stays beside the chat and updates as you keep talking, and its title bar expands it to full screen. Fullscreen view serves data visualizations, document editing or detailed project views, with the conversation input still available.

**Third, decide whether to ask or open directly.** If your library shows in the sidebar, you can skip asking Claude. Open the library, select "Artifacts" if there are tabs, and pick the connector's tile. Without a tile, click "New" in the top right, then "More templates" or "More," and choose the connector. At full page, work in it yourself or use the box at the bottom to ask Claude.

The side panel and opening from navigation are rolling out on the web and in Claude Desktop to accounts with the new Claude experience, and aren't on Claude Mobile yet.